Claude Enterprise, in both its self-serve and sales-assisted versions, includes ten features that the Team plan lacks. They are Claude Security, domain capture, migrating accounts using the organization's domains, role-based access, SCIM (System for Cross-domain Identity Management), audit logs, the Compliance API, custom data retention controls, a HIPAA-ready offering and inference hooks. Claude's pricing page lists each of these as "No" for Team.